**Do I have to ask Anthropic to issue an API key for our self-hosted Claude Managed Agents server? And once we have one, who on our side needs it?**

You get it from your own installation: setup of the server generates the server API key. Three kinds of clients hold it to authenticate their requests to the server:

- your applications, meaning your own code and scripts
- the `ant` CLI
- the admin CLI, `cma-server-admin`, which creates environments and their environment keys

Workers that poll the server for work are a separate case. They hold an environment key, which authenticates one environment's work queue and that environment's sessions.